**A stranger's link in a forum message**

Hana, a graduate student, receives a direct message from someone she doesn't know: a link to a "citation cleaner" built in Claude, with a note urging her to try it. Because the tool lives on Claude, she assumes it must be fine.

The tool is a shared Claude artifact, and another person made it. The guidance for shared artifacts is to open them only when they come from people you trust. Someone else's artifact should be handled the way you would handle a file from an unknown sender.

Hana wouldn't open an attachment from an account she has never dealt with, so she leaves this link alone. The same standard lets her open the study guide artifact that her lab partner sent, since she knows and trusts the person who shared it.